A 404 yields "Error: Resource not found. Please check the ID is correct.", a 403 yields "Error: Permission denied. You don't have access to this resource.", and a 429 yields "Error: Rate limit exceeded. Please wait before making more requests." Any other status reports that the request failed with that status. Anthropic's mcp-builder skill asks for such clear, actionable messages in its Node/TypeScript MCP guide, for existing v1 `@modelcontextprotocol/sdk` projects, and produces them after an `AxiosError` check inside `handleApiError`.

```typescript
import axios, { AxiosError } from "axios";

function handleApiError(error: unknown): string {
  if (error instanceof AxiosError) {
    if (error.response) {
      switch (error.response.status) {
        case 404:
          return "Error: Resource not found. Please check the ID is correct.";
        case 403:
          return "Error: Permission denied. You don't have access to this resource.";
        case 429:
          return "Error: Rate limit exceeded. Please wait before making more requests.";
        default:
          return `Error: API request failed with status ${error.response.status}`;
      }
    } else if (error.code === "ECONNABORTED") {
      return "Error: Request timed out. Please try again.";
    }
  }
  return `Error: Unexpected error occurred: ${error instanceof Error ? error.message : String(error)}`;
}
```